No one at a weather analytics firm installs software with Helm directly: manifests go into the cluster with `kubectl apply`. When a connect token leaks from the MCP tunnel that joins Claude Enterprise to the firm's forecast servers, the engineer reaches a step with nothing written for that tool and starts improvising a script.

The leak response already has a rule for this case. Installs deployed with Argo CD or with `kubectl apply`, including Kustomize, follow the Helm instructions wherever their tool has no instructions of its own. Where the tool does have its own, those apply.

The Helm conventions come along too. Unless a step says otherwise, commands use `values.yaml` and the name `mcp-tunnel`, and an install with another install name uses that name in place of `mcp-tunnel`.